**Q: Validity Engage plugin for Claude: where do the numbers come from?**

They come from Validity. According to the plugin's listing in the Claude marketplace, the data is pulled directly from Validity's APIs and then surfaced in Claude. When you use the Validity Engage plugin to look at Inbox placement, Deliverability, or Competitor Intelligence & Inspiration data, Validity's APIs are the origin and Claude is the place where you see the results. The connection is read-only, so the plugin retrieves data from Validity without changing it, and it requires an authenticated Validity account.